**Q: I don't use a screen reader, but I often run Claude Code over a really slow connection. Is the screen reader mode off-limits or pointless for someone like me?**

It's neither. Claude Code's screen reader mode was built with and for screen reader users, but its plain output helps other people too. Slow connections like yours are one case where it is useful. People who read on braille displays and people who want transcripts of their sessions are two more. The mode gives you plain, sequential text with added labels and cues and no visual embellishments. You need Claude Code version 2.1.181 or later, and then this command starts one session in the mode:

```
claude --ax-screen-reader
```